**Member list in Organization settings > Organization**

Organization settings > Organization shows a list of all members on a team for Claude Team and Enterprise plans. Two roles can view the list by navigating there: Admins and Owners. The same page is also where Owners update the team name, using the "Update" control under the current name.